`/import` is one of six slash commands included in the Tinydot plugin, which is listed in the Claude marketplace for writing, editing, reviewing and customizing tinydot sites. The command takes an external website and imports it into a tinydot site.